**`RollupRuleCreationRequest`: top-level fields**

`RollupRuleCreationRequest` is the input type for each entry sent to the TRES Finance mutation `createSubTransactionRollupRules`. Its required top-level fields are `name`, `interval` and `rule`. The fields `startDate`, `endDate` and `ruleId` are optional, and `ruleId` is used to edit a pending rule. The tres-rollup-rules skill for Claude Code also sets `createdBy` to `AI`.

```json
{
  "name": "ETH outflow gas — wallet-1 (daily)",
  "interval": "DAY",
  "createdBy": "AI",
  "rule": {
    "internalAccountId": 123,
    "assetId": "ethereum_native",
    "platform": "ETHEREUM",
    "balanceFactor": "OUTFLOW",
    "fees": "ONLY"
  }
}
```